**Verifying a Linear webhook delivery**

To check an incoming Linear webhook request, a receiver needs two things: the raw body of the `POST` and the `secret` belonging to the webhook. An HMAC-SHA256 of those raw bytes, keyed with the `secret` and encoded as hex, is the value that should appear in the request's `Linear-Signature` header. This verification step comes from the Linear GraphQL reference in the `linear-api` skill of Anthropic's claude-tag-plugins repository.